**Q: Is it fine to let Claude drive my everyday laptop, logged in to everything, while I experiment with computer use?**

That setup skips the recommended precautions. The computer use tool on Claude Platform hands Claude screenshot, mouse and keyboard control, and its risks differ from those of standard API features. They grow when the internet is involved. Consider these steps:

1. Run it in a dedicated virtual machine or container with minimal privileges, which guards against direct system attacks and accidents.
2. Keep sensitive data, such as account login information, out of the model's reach to prevent information theft.
3. Restrict internet access to an allowlist of domains so that Claude meets less malicious content.

A logged-in personal laptop fails at least the first two.